**Q: Standalone Claude Science app: when's the cutoff?**

The date depends on the plan. Anthropic said on December 15, 2026 that the standalone Claude Science app would be available until December 16, 2026, on Pro, Max, Ultra, and Team plans. Enterprise plans were given longer, with availability until January 8, 2027. Anthropic had already shared these dates with the app's users and admins earlier in December 2026. The app was being retired because Claude Science was moving into Claude on web and desktop.